Planning next quarter's work, the lone developer at a dog-boarding business wonders whether the check-in assistant needs a slot. Its Claude model is being phased out, and he would rather let an upgrade happen in the background.

No such upgrade is coming: Claude Managed Agents (beta) doesn't move agents to a newer model. The date to plan around is the retirement date on the Model deprecations page. After it, creating a session with an agent version on the retired model returns a 400 error, turns in existing sessions fail, and scheduled deployments stop starting sessions.

Before that date, he updates the agent's model and resends the settings that he wants to keep. He then moves version pins, scheduled deployments and any agents that list this one to the new version. Ongoing conversations need new sessions, because an existing session can't change its model.